`prompt_assembly.py`, in the `commerce_common` package of anthropics/commerce-agents, determines the layout of what is sent to the model. It decides where cache breakpoints go, and there are three places: the static system block, the tool array and the newest persisted message. The module also positions the per-request context, which goes in a system message after the user's message each turn. For what the package's README calls earlier models, the context is put in a second system block instead.